`login_client_id` is the client ID of the application that terminal login uses on a self-hosted Claude Managed Agents server. It's a field of an `auth.issuers` entry, and only one issuer can set it. The companion field `login_scopes` sets the scopes that the login requests. Its default is `[openid]`, and it needs `login_client_id`.

```yaml
# fields of one auth.issuers entry
login_client_id: terminal-login-client
login_scopes: [openid]
```